**As a manager, I assume the Payhawk plugin only shows me what's pending, and I still have to leave Claude to approve anything. Correct?**

No, the approval itself can happen in Claude. The marketplace listing for Payhawk, the spend management platform, says managers and approvers can approve or return an expense without leaving Claude. Before deciding, they can see everything waiting on them and review an expense together with its documents and policy context. The plugin's tool list includes approve_or_return. Payhawk also states that every action respects your organization's approval workflows, spend policies and roles, and that sensitive actions ask for confirmation before they run.